# Porting an agent from Python to TypeScript in the Claude Agent SDK

Moving an agent between the two Agent SDK languages mostly means renaming options and changing how messages are recognized.

| Purpose | Python | TypeScript |
| :- | :- | :- |
| Auto-approve tools | `allowed_tools` | `allowedTools` |
| Load project settings | `setting_sources=["project"]` | `settingSources: ["project"]` |

The meaning is identical on both sides. Tools named in the allow list, such as `["Read", "Edit", "Bash", "Glob", "Grep"]`, are approved automatically without prompting, so the agent works autonomously. The `"project"` value brings in CLAUDE.md, skills and hooks from the current directory.

In TypeScript, `query` comes from `@anthropic-ai/claude-agent-sdk`, takes one object with `prompt` and `options`, and is consumed with `for await`. Messages are told apart by their `type` field. The session ID is available on the `system` message whose subtype is `init`, and the final outcome arrives with type `result`.

```typescript
import { query } from "@anthropic-ai/claude-agent-sdk";

let sessionId: string | undefined;

try {
  for await (const message of query({
    prompt: "Find and fix the bug causing test failures in the auth module",
    options: {
      allowedTools: ["Read", "Edit", "Bash", "Glob", "Grep"],
      settingSources: ["project"]
    }
  })) {
    if (message.type === "system" && message.subtype === "init") {
      sessionId = message.session_id;
    }
    if (message.type === "result") {
      console.log(`Ended with ${message.subtype}`);
    }
  }
} catch (error) {
  console.log(`Session ended with an error: ${error}`);
}
```

Hooks, the callbacks that fire at points in the agent loop, have a shared core. `PreToolUse`, `PostToolUse`, `UserPromptSubmit`, `Stop`, `SubagentStart`, `SubagentStop` and `PreCompact` exist in both SDKs. A port in the opposite direction needs more care, because TypeScript has additional events that Python does not yet support.